A warehouse picking assistant is about to go live for a distributor. Its developer sent a few trial questions, got answers back, and marked the storage setup as done without contacting anyone.

Half of the check is missing. The distributor holds its own bucket under Enterprise Frontier Safeguards (EFS) on Claude Platform, so verification takes both companies and happens before real traffic. The developer sends test requests through the workspace linked to the distributor, each with the distributor's user profile ID. The distributor then looks in its Amazon S3 or Google Cloud Storage bucket for the new objects. On Cloud Storage, it looks in the customer's own folders.

An answered request proves little, since an unlinked workspace also accepts the distributor's requests. New objects can take a while to appear, so an empty bucket at first glance calls for another look later. Production traffic follows once the distributor sees them.